**I'm new to the Zoom plugin for Claude. I remember we talked about the budget in early March, but I have no meeting ID. Can Claude still find that meeting?**

Yes, that is the case the Zoom MCP tool `search_meetings` is meant for. The zoom-mcp skill of the Zoom plugin, in Anthropic's knowledge-work-plugins repository, says to use it when the user starts from what was discussed rather than from a known meeting ID. The tool searches by topic or time range. The `q` parameter holds the search text, `from` and `to` take dates written like "2026-03-01", and `page_size` can be set as well. The skill's example looks like this:

```text
search_meetings
  q: "budget review"
  from: "2026-03-01"
  to: "2026-03-06"
  page_size: 10
```